**An MCP error message that states the rule and the current date**

"Dates must be in the future. Current date is 08/08/2025" tells the caller two things: what the rule is and which day it is measured from. A Model Context Protocol (MCP) server returns that text as a Tool Execution Error (a result with `"isError": true`) in one published example, where the `tools/call` arguments change between attempts:

```typescript
// First call to book_flight
departureDate: "12/12/2024"  // Past date

// Corrected call to book_flight
departureDate: "12/12/2025"  // Future date
```

The illustrated model reads the message and moves to a future date. This exchange comes from SEP-1303, a Final proposal created 2025-08-05; the current MCP specification remains the authority on requirements.